**The `claude://` URL scheme in Claude Desktop**

`claude://` is the URL scheme that Claude Desktop responds to on macOS, Windows, and Linux, much as a web browser responds to `https://`. A link that uses this scheme is called a deep link, because it opens the app at a specific place inside it. The destination can be a chat, a Claude Cowork session, or a Claude Code session. Such links can come from a website, a script, or another app.

```
claude://claude.ai/new
claude://cowork/new
claude://code/new
```

In order, these three links open a new chat, a new Cowork session, and Claude Code.